**The start of my agent's reply sometimes never shows up in my logs. I send the prompt to a Claude Managed Agents session and subscribe right after. Is that related?**

It can be. A session's event stream delivers only the events that occur after it opens, so anything that happens between your send and your subscription is not delivered on that stream.

Swap the two steps so the stream is live before the `user.message` goes out. In TypeScript:

```typescript
const stream = await client.beta.sessions.events.stream(session.id);
await client.beta.sessions.events.send(session.id, {
  events: [{ type: "user.message", content: [{ type: "text", text: "Review the auth module" }] }],
});

for await (const event of stream) {
  console.log(event.type);
}
```

This order is called stream-first: open the stream, then send.